Airbnb Search & Listings, a Desktop Extension in the Claude plugin marketplace, lets a search of Airbnb listings be narrowed by several filters. Its listing on claude.com names four of them: location, dates, guest count and price range. The list ends with "and more", so these four are examples and the extension is described as having further filters that the page does not name.